The heartbeat snapshot of the Hardware Buddy BLE Protocol tells a device what the Claude desktop app's sessions are doing. `total` counts all sessions, `running` counts those actively generating, and `waiting` counts those blocked on a permission prompt. `msg` is a one-line summary for a small display, and `entries` holds a few recent transcript lines, newest first. Three signals follow: `running > 0` means something is generating, `waiting > 0` means a prompt is blocking, and `total == 0` means nothing is open. The relevant fields look like this:

```json
{
  "total": 3,
  "running": 1,
  "waiting": 1,
  "msg": "approve: Bash",
  "entries": ["10:42 git push", "10:41 yarn test", "10:39 reading file..."]
}
```